A ferry-timetable bot looks up sailings with a tool, and its developer is unsure how much to trim from the last exchange when carrying it past a summary. Should the lookup be removed along with the reasoning? What about a turn that ends up blank?

In Anthropic's keep-recent-turns example for threshold compaction, the beta Claude Messages API feature (header `compact-2026-01-12`) that summarizes older context into a `compaction` block, text blocks and tool blocks in the kept turns are left exactly as they were. Only the assistant turn's `thinking` and `redacted_thinking` blocks come out. An assistant turn with no content remaining after that removal is dropped. The Python example does so with one filter:

```python
preserved_messages = [
    message for message in preserved_messages if message["content"]
]
```

`preserved_messages` is the last three messages after thinking removal, and it follows the `assistant` message that holds the block.